To read a PDF's text with its layout, or to step through its tables one row at a time, the file is opened in a `with` block and its pages are looped over:

```python
import pdfplumber

with pdfplumber.open("document.pdf") as pdf:
    for page in pdf.pages:
        text = page.extract_text()
        print(text)
        tables = page.extract_tables()
        for table in tables:
            for row in table:
                print(row)
```

Text comes from `extract_text()`, and the tables on a page come from `extract_tables()`. Both page methods belong to pdfplumber, the library that Anthropic's `pdf` skill (`skills/pdf/SKILL.md` in anthropics/skills) uses for this kind of extraction.